**PostToolUse in Claude Code only fires on success, right? I'm writing one for our managed settings and planned to skip error handling.**

Keep the error handling. The general rule is what you remember: a `PostToolUse` hook runs right after a tool completes successfully, and its matcher filters on tool name using the same values as `PreToolUse`. Hooks that come from managed settings are the exception. In the main conversation, Claude Code also runs those `PostToolUse` hooks after some calls that failed, so your handler should cope with either outcome.

One difference shows up in the input. The `tool_response` field holds the result the tool returned, and for a failed call it is the error text as a string.